**Keeping a financial table from going stale**

Figures that stop at the last fiscal year can be 6+ months out of date, according to S&P Global's tear-sheet skill, and bankers cross-check valuations against last-twelve-months (LTM) numbers. Claude is therefore told to extend a table of three actual fiscal years with one more column whenever LTM data exists. That column sits to the right of the latest fiscal year, under a heading in the form "LTM [quarter end date]", such as "LTM Q3 2025". The resulting table is the Financial Summary (3-Year + LTM) of the skill's IB/M&A tear sheet.